The filters on the Compliance API remote session list (`GET /v1/compliance/apps/sessions/remote`, Claude Enterprise only) work along three dimensions. `organization_ids[]` takes up to 500 values; without it, the list spans every claude.ai organization that the key can read. `user_ids[]` takes 1–10 values and matches the owning user, so agent-owned sessions are excluded whenever it is set. The `created_at` range parameters (`gte`, `gt`, `lt`, `lte`) take RFC 3339 timestamps. No filter exists for `scheduled_task_id`.